Capacity planning falls to Noor, a site reliability engineer who wants a chart of her organization's Claude consumption along a time axis. Her Go exporter needs results that arrive grouped by period.

The usage report in the organization analytics of the Anthropic Go SDK returns items called time buckets, which are entries that each cover a span of time. The beta method is `client.Beta.Organization.Analytics.UsageReport.List`, and the request it sends is GET /v1/organizations/analytics/usage_report.

```go
// client is the SDK client, ctx is a context.Context
// query is an anthropic.BetaOrganizationAnalyticsUsageReportListParams
report, err := client.Beta.Organization.Analytics.UsageReport.List(ctx, query)
```

The result type is `*pagination.ReportPageCursor[anthropic.BetaAnalyticsUsageReportTimeBucket]`. Noor should not confuse it with `client.Beta.Organization.Analytics.Usage.List`, a separate method that calls /v1/organizations/analytics/usage and returns `anthropic.BetaAnalyticsUsageItem` items.